Some tools on Claude Platform have a schema that Anthropic defined, yet the developer's application still has to run every call, just as it would for a function the developer defined. Claude responds with a `tool_use` block, and the application executes the operation. Tools that behave this way are classed as client tools rather than server tools, since the location of execution is what matters. Two that fit the description are `text_editor` and `bash`.